# Exercise: Find the Faults in a Claude Tag Credential Request

The body below is meant to add a `bearer` credential, the type that sets HTTP headers on Claude's requests, to a Bundle through the Claude Tag API (beta, Claude Enterprise organizations only). It contains five faults.

```json
{
  "display_name": "",
  "allowed_hosts": ["api.example.com"],
  "type": "bearer",
  "auth": {
    "headers": [
      {"name": "Authorization", "value": "Bearer YOUR_TOKEN "},
      {"name": "authorization", "value": "Bearer OTHER_TOKEN"},
      {"name": "Proxy-Authorization", "value": "Bearer PROXY_TOKEN"}
    ]
  }
}
```

## Answers

1. **Blank name.** `display_name` is required and can't be blank. It must also be a single line and free of the text `sk-ant-`.
2. **Misplaced type.** The kind of credential goes in `auth.type`, beside that kind's fields. The choices are `bearer`, `basic`, `gcp_service_account_key` and `oauth2_jwt_bearer`.
3. **Trailing space.** The first `value` correctly includes the `Bearer` scheme, since it must be the whole header value, but a value may neither start nor end with a space.
4. **Repeated name.** Case is ignored in header names, which makes `Authorization` and `authorization` one name used twice.
5. **Forbidden header.** Names starting with `Proxy-` are off limits, as are `Connection`, `Content-Length`, `Host`, `Keep-Alive`, `TE`, `Trailer`, `Transfer-Encoding` and `Upgrade`.

A single refused field means that the API saves nothing, so fixing most of the faults is not enough.

## Corrected body

```json
{
  "display_name": "Example service token",
  "allowed_hosts": ["api.example.com"],
  "auth": {
    "type": "bearer",
    "headers": [
      {"name": "Authorization", "value": "Bearer YOUR_TOKEN"}
    ]
  }
}
```

All three required fields (`display_name`, `allowed_hosts`, `auth`) are present. The one header has its required `name` and its required, secret `value`, and it will take the place of any same-named header in Claude's request.